**Holding automatic GKE upgrades for Managed Agents**

A hold on automatic upgrades protects self-hosted Claude Managed Agents on older GKE versions. Below 1.36.3-gke.1767000, the install relies on the Agent Sandbox add-on's `v1alpha1` API, and an automatic upgrade can break its sandboxes. A new install of the latest release on such a cluster sets the hold, installs, and migrates its sandboxes before the hold expires. Release 0.16.0 also needs the hold and stays on GKE 1.35, since GKE cannot go back to an earlier minor version.